**Which datasets does the Claude agentic search harness target, and can I load them as they come?**

The June 25, 2026 Claude Cookbook harness, a Python agent loop on the Messages API, targets two benchmarks. BrowseComp has 1,266 questions and comes from Wei et al., 2025 (OpenAI). DeepSearchQA has 900 questions and is available on Kaggle Benchmarks. Plan on a mapping step when you load either one, because the harness expects every row to have three fields: `problem` (the question), `answer` (the reference answer), and `answer_type`. In the notebook's demo questions, `answer_type` takes values such as "Single Answer" and "Set Answer". Map the dataset's own schema onto those three field names at load time.